**Configuring and debugging @Claude agents**

When an @Claude (Claude Tag) agent has to be configured or debugged, the questions may concern agent scopes, profiles, connections, or plugin and skill loading. One helper plugin addresses all four of these subjects. Its contents are a slash command and two skills that consist only of documentation. Anthropic publishes it as claude-tag-troubleshoot in the claude-tag-plugins repository on GitHub.